**Q: I have thousands of prompts to send to Claude, and I don't need the answers the instant I ask. Is there something cheaper than calling the Messages API one request at a time?**

Use the Message Batches API on Claude Platform. It accepts a large volume of Messages requests and processes them asynchronously: you submit the whole group, check on its progress, and collect the results after processing ends. Batching reduces costs by 50%, so it suits bulk operations like yours. In Anthropic's Python SDK, the Claude Cookbook's batch processing tutorial (October 8, 2024) reaches the feature through the beta namespace `client.beta.messages.batches`, using `create` to submit a batch, `retrieve` to monitor it, and `results` to read the individual outcomes.